**Over 30K offerings, comparisons and private offers**

Over 30K software, data and services offerings make up the pool that a Claude user can search for a technology solution, by the count given in a Claude marketplace listing on claude.com. The same listing says users can also weigh alternatives against each other and ask sellers for private offers. These claims describe the AWS Marketplace MCP, offered as the AWS Marketplace plugin for Claude.